The recipe scaler at a small brewery is a command-line program on the owner's back-office machine. The developer who maintains it wants a Claude agent to run that program locally, and she would rather not write the code that picks up jobs and reports results.

Claude Managed Agents offers prebuilt self-hosted workers for this. A worker is a process on your own host that claims sessions from a queue and runs their tool calls. It comes as the `ant` CLI worker or as an SDK worker in Python, TypeScript or Go.

These workers are a beta feature on both the Claude API and Claude Platform on AWS, so her requests need one beta header:

```
managed-agents-2026-04-01
```

A beta header gives access to experimental features before they become part of the standard API. The value above, date included, is the required one.